In his first week, a sales development rep has to send a first email to a stranger, run an introductory call and then write again afterward. He wants to know how his tone should shift across the three. The Tone-by-Context Matrix in the guideline template of Tribe AI's Brand Voice plugin for Claude Cowork rates each context on formality, energy and technical depth:

| Context | Formality | Energy | Technical Depth | Key Principle |
|---|---|---|---|---|
| Cold outreach | Medium | High | Low | Hook fast, earn attention |
| Discovery calls | Medium | Medium-High | Medium | Ask more than tell |
| Follow-up email | Medium | Medium | Low-Medium | Add new value each touch |

Formality stays at medium throughout. Energy steps down from high in cold outreach to medium-high on the call and medium in the follow-up, and technical depth is highest on the discovery call.